**`betaAgentToolset20260401` and its Python and Go names**

`betaAgentToolset20260401(ctx)` is the TypeScript SDK function that builds the standard toolset for a self-hosted worker in Claude Managed Agents (beta). Python calls it `beta_agent_toolset_20260401(env)`, and Go calls it `agenttoolset.BetaAgentToolset20260401(env)`. In each language the argument is an `AgentToolContext`, the object that defines the working directory and path policy for tool calls. The return value holds six implementations: `bash`, `read`, `write`, `edit`, `glob` and `grep`.